A florist wants an online ordering tool for her shop. She can explain exactly how it should work, but she cannot program, set up a database or put a site online. She wonders whether any service handles all of those steps from a plain description.

Emergent is an AI platform that aims to make building software as simple as having a conversation. Anthropic's customer case study on Emergent describes the company's autonomous coding agents, built with Claude. An autonomous agent is an AI system that carries out a chain of tasks on its own. Emergent's agents run in cloud-based development environments. There they write the code, manage databases, handle deployment and debug issues without human intervention. Those four jobs cover the steps that the florist cannot do herself.